Enterprise security requirements were a key consideration for a financial platform that served over 200 public companies and had grown enterprise revenue 80% in the preceding year, as reported in an Anthropic case study. The platform is Brex, and the study says the Amazon Web Services (AWS) environment, in which Brex uses Claude through Amazon Bedrock, aligns with those requirements.